A help desk product on Claude Fable 5.2 has one known bug that edits earlier turns, and affected chats end in 400 errors. The fix ships next week, and the team wants those chats to keep going until then.

The relevant setting is `prefix_mismatch_behavior`. It decides what happens when a `thinking` block is sent back after the `system` prompt, `tools` or messages before it changed. The default, `"error"`, returns a 400 error and suits code where a mismatch can only mean a bug. The other value, `"drop_block"`, drops the affected blocks and continues without that reasoning. It needs the `thinking-binding-controls-2026-08-01` beta header.

The team can use `"drop_block"` as a stopgap only, because dropping blocks can raise output tokens. Monitoring follows the choice: watch the 400 errors under `"error"`, or the `input_transformations` entries under `"drop_block"`.